**Claude Fable 5.1, Fable 5 and Opus 4.7 with background compaction**

Claude Fable 5.1, Claude Fable 5 and Claude Opus 4.7 can be used for background compaction, the beta Messages API feature that requests a summary while the conversation proceeds, on the Claude API, Amazon Bedrock, Amazon Bedrock (bedrock-runtime), Claude Platform on AWS, Claude Models on Google Cloud (Google managed) and Microsoft Foundry (hosted on Anthropic). The one supported platform that lists none of the three is Microsoft Foundry (hosted on Azure).